Priya leads a logistics team whose cloud spending and access control already run through one Google Cloud project. She wants her developers to use Claude Code, with access and charges staying in the Google Cloud setup they already have.

Claude Models on Google Cloud (Anthropic managed) fits. It is the Claude API, operated by Anthropic but reached through the customer's own Google Cloud project. It relies on Google Cloud credentials, Google Cloud IAM for permissions, and Marketplace billing.

With Claude Code v2.1.307 or later, a developer connects by signing in to Google Cloud and setting three environment variables: `CLAUDE_CODE_USE_ANTHROPIC_GOOGLE_CLOUD`, `ANTHROPIC_GOOGLE_CLOUD_PROJECT` and `ANTHROPIC_GOOGLE_CLOUD_WORKSPACE_ID`. Teammates who prefer the Claude Desktop app can use the same offering in its **Code** tab, which has its own Claude Desktop setup guide.